# Worked example: a GitHub agent that acts as one end user (Claude Managed Agents, Python SDK)

This example uses the `client.beta` namespace of the Anthropic Python SDK. It assumes a vault already exists. A vault is a per-user container of credentials, and this one holds a token for `https://api.githubcopilot.com/mcp/`, with the user's internal ID in its `metadata`.

**Declare the server and its tools.** An agent reaches a Model Context Protocol (MCP) server through two entries: one in `mcp_servers` and one `mcp_toolset` in `tools`. The toolset's `mcp_server_name` has to equal the server's `name`.

```python
from anthropic import Anthropic
client = Anthropic()

agent = client.beta.agents.create(
    name="cookbook-operate",
    model="claude-sonnet-5-5",
    system="You navigate GitHub repositories on behalf of the logged-in user.",
    mcp_servers=[{"type": "url", "name": "github",
                  "url": "https://api.githubcopilot.com/mcp/"}],
    tools=[{"type": "mcp_toolset", "mcp_server_name": "github",
            "default_config": {"enabled": True,
                               "permission_policy": {"type": "always_allow"}}}],
)
```

**Create an environment and a session.** No token appears in the agent definition. The credential is wired in when the session is created, through `vault_ids`.

```python
env = client.beta.environments.create(
    name="cookbook-operate-env",
    config={"type": "cloud", "networking": {"type": "unrestricted"}},
)
session = client.beta.sessions.create(
    environment_id=env.id,
    agent={"type": "agent", "id": agent.id, "version": agent.version},
    vault_ids=[vault.id],
    title="Operate demo",
)
```

**Send the user's request.** A turn begins with a `user.message` event whose content is a list of text blocks.

```python
client.beta.sessions.events.send(
    session_id=session.id,
    events=[{"type": "user.message", "content": [{"type": "text",
        "text": "List the three most recently updated repos in the anthropics org."}]}],
)
```

Each GitHub call that the agent makes in answering this request goes out under the vault's credential. To audit the run later, read the vault's `metadata`, which identifies the end user the agent was acting for.